A bookkeeper's agent prepares supplier payments through an approved payment tool. One morning it tries to submit an amount far larger than usual. She wants odd values caught and risky actions held until she says yes.

Two controls in Anthropic's Zero Trust for AI Agents guide apply. Parameter validation checks tool call arguments before execution and rejects parameters that exceed expected ranges or contain suspicious content; the guide says it can, and should, happen on both the agent side and the tool side. Approval escalation requires high-risk tool invocations to pause for human review. The bookkeeper should see a clear description of the intended action, and her approval decision should be logged, because forensics will be needed later to explain and justify what happened.